**Q: I have a credential saved in a vault. Which Claude API call changes it?**

Use the Update a Credential endpoint, which is part of the Claude API's beta. It is a POST request whose path carries two identifiers:

```
POST /v1/vaults/{vault_id}/credentials/{credential_id}
```

The first path parameter, `vault_id`, is the identifier of the vault that contains the credential. The second, `credential_id`, is the unique identifier of the credential you want to update. Both are strings. On the Anthropic-hosted API, the full URL is `https://api.anthropic.com/v1/vaults/$VAULT_ID/credentials/$CREDENTIAL_ID`, and the request is sent with the beta header `anthropic-beta: managed-agents-2026-04-01`.